SSPL, BUSL, Commons Clause, Elastic License and fair-source are source-available licenses that fall in the non-OSI category, and one of Anthropic's legal skills says outright that they are not open source. A dependency under any of them gets flagged when Claude reviews a manifest, a single library or outbound code for license compliance. The skill that makes this call is `oss-review`, found in the `ip-legal` plugin of the claude-for-legal repository.